Three jobs sit on an IT manager's list: everyday ticket handling, a huge nightly batch of record updates, and one tricky migration that cannot be redone. All will run on Claude Opus 4.7 controlling a computer, and he needs to choose how much reasoning each gets. Anthropic's May 13, 2026 article "Best practices for computer and browser use with Claude" recommended effort levels, which control thinking depth, by scenario. High was the default for most use cases, giving enough reasoning to plan complex multi-step interactions without significantly increasing token usage; that fits the tickets. Low was for high-throughput or cost-sensitive work such as the batch, because it uses fewer tokens while giving quality between Claude Opus 4.6's high and max settings. Max was for highly challenging one-shot tasks that must be right on the first attempt, like the migration.